On a kiosk page that suggests paint colors, every call from the browser to `api.anthropic.com` fails with a cross-origin error, while the same request succeeds from a server script. The developer spends an afternoon adjusting front-end settings with no result.

The cause is the organization's zero data retention (ZDR) arrangement with Anthropic. Organizations with ZDR cannot call the Claude API directly from a browser, because the API rejects their cross-origin (CORS) requests. CORS is the browser mechanism for calling a domain other than the one that served the page.

The fix is architectural. A web application in a ZDR organization sends its Claude API requests from its own back end:

1. The kiosk page posts the shopper's question to the paint company's server.
2. That server calls the Claude API.
3. The server passes Claude's reply back to the page.